**`connection_id` and `connection_type` on SSO activities**

`connection_id` identifies the single sign-on (SSO) connection involved in a Claude Compliance API activity. It is an optional, nullable string on `org_sso_connection_activated`, `org_sso_connection_deactivated` and `org_sso_connection_deleted`. `connection_type` is narrower: among those three types, only `org_sso_connection_activated` has it. It is also optional and nullable, and it names the kind of connection that was activated, for example "OktaSAML" or "GenericOIDC". All three activities come from `GET /v1/compliance/activities`.